Finance has asked the engineer behind a scholarship discovery app for a list of every billable item before an upgrade. The engineer knows the new setup has Claude running code over lookup results and pencils in a separate line for that compute.

That line can be removed. The upgrade moves the web search tool to `web_search_20260209` or later, which brings dynamic filtering: Claude writes and runs code that keeps only relevant results before they enter the context window. The API provisions the code execution automatically, and code execution calls made this way carry no additional charges beyond the standard token costs.

This statement covers only the code execution that filtering triggers. On tokens, filtering works in the app's favor, since it reduces token use on search-heavy requests. It requires a Claude 4.6 or later model, for example `claude-sonnet-5-6`, or Claude Mythos Preview.